**Won't adding Opus on top of Sonnet just raise my bill?**

*Two models must cost more than one, so I've ruled out Claude's advisor tool for our complex Sonnet jobs.*

That assumption doesn't hold for an Opus advisor. The advisor tool (beta on the Claude API, header `advisor-tool-2026-03-01`) has an executor model, here your Sonnet model, consult a higher-tier advisor model for strategic guidance mid-generation. For teams running Sonnet on complex tasks, an Opus advisor keeps total cost similar or lower; one example pair is `claude-sonnet-5` with `claude-opus-5-6`. If quality matters most to you, choose Claude Fable 5.2 as the advisor, which maximizes the quality lift. Outcomes depend on the task, so evaluate either option on your own workload before committing.